Claude for iOS drafts new messages and emails but does not read the ones already on the device. After Claude prepares a draft, it shows a preview card in the conversation, and tapping the card opens Messages, Mail or a supported third-party app such as WhatsApp with the content pre-filled. The user reviews it there and sends it as usual. This drafting feature requires no permissions, because it relies on the device's built-in sharing system.